Renee maintains a support dashboard that shows the results of customers' device and connection tests. The tests finish, yet several fields come up undefined when her code reads the results.

Those results are the Zoom Probe SDK's final report. The Zoom plugin's troubleshooting guide, "Probe SDK Common Issues", in Anthropic's knowledge-work-plugins repository, treats undefined fields during parsing as a report field mismatch in app code. It points to two pairs of names and advises a compatibility adapter, a layer that copes with either name, for each pair:

- `basicInfo` vs `basicInfoEntries`
- `supportedFeatures` vs `featureEntries`

A parser written for one name in a pair finds nothing when the report carries the other. The guide also advises pinning the SDK version and aligning parser tests to that version. Renee adds both adapters, pins the version her dashboard uses, and updates her parser tests to match it.